**Q: I'm new to this. I ran the recalculation script from the xlsx skill in claude-agent-sdk-demos and got JSON back. How do I read it?**

The JSON from `recalc.py`, part of the xlsx skill in the excel-demo of anthropics/claude-agent-sdk-demos, has up to four fields. `status` is either "success" or "errors_found". `total_errors` is the total error count, and `total_formulas` is the number of formulas in the file. `error_summary` appears only when errors are found; it gives each error type a `count` and a list of `locations`:

```json
"error_summary": {
  "#REF!": {
    "count": 2,
    "locations": ["Sheet1!B5", "Sheet1!C10"]
  }
}
```

When `status` is `errors_found`, the skill tells Claude to check `error_summary` for the error types and locations, fix those errors, and recalculate again.